**Annotated config: `_state.json` after two rounds**

An eval hill-climbing loop improves a Claude-powered app by changing it and rerunning a fixed eval. Its working directory defaults to `.claude/hillclimb/<flow>/`, and `_state.json` there carries both loop state and report configuration.

```json
{ "current_round": 2, "reps": 2,
  "goal": {"target": "pass", "direction": "higher", "hold": ["cost_usd"]},
  "approve_each_round": false,
  "best": {"round": 1, "test_score": 0.70},
  "train_ids": ["case_01"], "test_ids": ["case_02"],
  "harness_paths": ["eval/run-eval.mjs", "eval/grade.mjs"],
  "metrics": [
    {"id": "pass",      "kind": "binary", "label": "Pass"},
    {"id": "quality",   "kind": "judge"},
    {"id": "verbosity", "kind": "float",  "better": "lower"}
  ],
  "perf_fields": [ {"id": "latency_s", "label": "Latency", "unit": "s"} ],
  "prices": { "my-custom-model": {"in": 2.0, "out": 8.0} } }
```

**Progress.** `current_round`, `reps` and `best` say where the loop stands. `best.round` counts from 0, which is the baseline. This `goal` raises `pass` while holding `cost_usd`.

**Split.** `train_ids` and `test_ids` are the only required keys. Everything else is optional.

**Harness.** `harness_paths` names the harness files. A companion key, `harness_sha`, is absent above because people do not type it: the runner writes it on `--approve-harness`, and it is never edited by hand.

**Metrics.** Every entry has an `id` and a `kind` such as `binary`, `judge` or `float`, and may add `label` or `better`. The first `binary` metric, or `metrics[0]` when there is none, is the report's headline. Leave the list out and the report infers metrics from the union of grade keys in the results.

**Performance and rates.** A `perf_fields` entry is an `id`, a `label` and a `unit`; a cost column would be `{"id": "cost_usd", "label": "Cost", "unit": "$"}`. `prices` attaches `in` and `out` rates to a model name.